**Finding the failing layer before fixing a Zoom integration**

A Zoom integration can break in authentication, in webhooks, in an SDK join, in MCP transport or in a real-time media workflow, and the layer at fault should be isolated before any fix is proposed. That is the stated purpose of a skill in the partner-built Zoom plugin for Claude, whose description says to use it when those workflows "are failing and you need to isolate the layer before proposing a fix." The skill is debug-zoom-integration, in the anthropics/knowledge-work-plugins GitHub repository.